The restriction questions of `/claude-api latency-optimize` set the bounds of a latency optimization for a Claude application. There are four. Cost per task: no extra cost, up to double today's cost, or no cost limit. Quality: no drop, or allow a quality drop. Latency metric: time to last token (TTLT) or time to first output (TTFT). Requests: typical (p50), slow (p90) or slowest (p99). Questions that the request already answers, or that the code settles beyond doubt, are left out.